**Five overrides in twelve months**

A clause overridden 5+ times in a rolling 12-month window triggers a proposed playbook update in Anthropic's claude-for-legal Commercial Counsel plugin. The count comes from the deviation log, and the check is data-triggered after each run of the deal-debrief agent rather than set to a fixed day. The agent making these proposals is playbook-monitor, and this command walks a user through the pending ones:

```
/commercial-legal:review-proposals
```